When the upstream weather service is down, Daniel's server for farm managers returns an empty string. The assistant has nothing to go on and cannot tell the farmer whether there is no forecast or whether something broke. Daniel has started inventing his own failure format inside the result text.

A Model Context Protocol (MCP) server built with the TypeScript SDK has a simpler route: throw an error inside the tool handler, the function that runs when the model calls the tool. The weather tutorial does this after a failed request:

```typescript
const forecastData = await makeNWSRequest<ForecastResponse>(forecastUrl);
if (!forecastData) {
  throw new Error("Unable to fetch detailed forecast.");
}
```

`makeNWSRequest` is the tutorial's helper for calling the NWS weather API. The thrown error reaches the client as a tool result marked as an error, which lets the model see what went wrong.